A special education teacher wrote down his rules for using AI last fall, filed them away and considered the matter closed. Since then he has moved to a different grade, met a new group of students and been given a different tool. The Claude Academy course AI Fluency for K-12 Educators treats ethical AI use as continuous, so a personal stance is not something to write once. Educators should revisit their ethical commitments as their students, context and tools change. All three have shifted for this teacher, so he rereads what he wrote: the decisions he won't hand to AI, when AI is useful to him or his students, and what he does when unsure. He then updates whatever no longer fits his classroom.